Validate Plugin Marketplace Repository is a Plugins API endpoint, called as `POST /v1/organizations/plugin_marketplaces/validate_repository`. It checks whether a plugin marketplace held in a public GitHub repository would synchronize into claude.ai, and it neither connects nor stores the marketplace while doing so. A marketplace directory packaged as a `.zip` goes to a different endpoint, Validate Plugin Marketplace Archive. The Plugins API is available only to Claude Enterprise organizations, excluding those with HIPAA readiness enabled.